Finance asks Jun, who manages the device fleet at a games studio, where the AI money goes and who is using what. He can report on the agents running on company machines, but chats in the Claude web and desktop apps are not in his record.

Origin provides endpoint observability for agentic AI: every AI agent on the fleet, what it did, and where AI spend goes. Through the Claude Compliance API, it adds Claude Enterprise usage from claude.ai and Claude Desktop. That usage is attributed to each user and folded into the same record as the agents that Origin observes.

The studio's Primary Owner enables the Compliance API from Organization settings > API, a step that no other role can perform. An access key is created there by clicking "+Create key" under Keys. Jun finishes by following the Origin setup guide.